**The agent stopped without doing the job. Can C# tell me why a Claude Managed Agents session went quiet, for instance whether it refused?**

Look at the `BetaManagedAgentsSessionStatusIdleEvent` that the session's event stream delivers. In the C# SDK for Claude Managed Agents (beta), `idle.StopReason.Type.Raw()` gives the stop reason's type, and `idle.StopDetails` can show a refusal. Log both:

```csharp
case BetaManagedAgentsSessionStatusIdleEvent idle:
    Console.WriteLine($"Idle: {idle.StopReason.Type.Raw()} {idle.StopDetails}");
    done = idle.StopReason.Value is not BetaManagedAgentsSessionRequiresAction;
    break;
```

This case belongs in a `switch` on each event's `.Value`, and `done` is the flag that breaks your read loop. One stop reason is an exception: when `StopReason.Value` is `BetaManagedAgentsSessionRequiresAction`, the turn isn't over, so `done` stays false and the client goes on reading events.